**The `/claude-api` migration check command**

`/claude-api` begins a command that has Claude check what would break in a move to Claude Opus 5.6:

```text
/claude-api list what breaks moving to claude-opus-5-6. Don’t edit code.
```

The first sentence names the target model, `claude-opus-5-6`, and requests a list of breakages. The second sentence tells Claude to leave the code as it is, so the result is a list of findings and not a set of edits.